OpenTelemetry export stands apart among the three ways to track subscription-plan Claude Code usage: it has no plan requirement. The other two are restricted. The Analytics dashboard in claude.ai is available on Team and Enterprise plans, and the Claude Enterprise Analytics API serves Claude Enterprise organizations only. These options matter because the Claude Code Analytics API, part of the Admin API, doesn't return usage from people who sign in with a Claude subscription.